**From `archived` status to the call behind it**

A `status` of `archived`, together with refusal of requests made with the key, is the state a Claude API key ends up in after revocation. An application that keeps sending a revoked key will have its requests turned away, and the change is permanent. The operation that puts a key in this state is the beta Revoke API Key endpoint, a POST to `/v1/organizations/api_keys/{api_key_id}/revoke`.